Between 1 and 15KB is the stated size of the files saved by the first two steps of Anthropic's clinical trial protocol workflow. They hold structured data so that it can be accessed programmatically and parsed without difficulty. Step 0 (collecting intervention information) and Step 1 (researching similar protocols) are the steps that produce them. The clinical-trial-protocol-skill in anthropics/life-sciences calls these files JSON waypoints.